A plan in which Claude installs an extra Python package midway through a server-side coding task will not work on the Claude API. The environment cannot reach the internet, so packages beyond the pre-installed set cannot be added at runtime. Design such tasks around libraries that are already present, for example numpy or openpyxl. The restriction comes from the full sandboxing of the code execution tool's container.